# Code review: a Python function that misreads Claude API responses

This helper turns an HTTP status and parsed JSON body into advice for operators.

```python
def advise(status, body):
    if status == 400:
        return "enable 30-day retention"
    if status == 404:
        return "enable 30-day retention"
    return "feature is covered by the BAA"
```

**The 400 branch merges two causes.** Both have the type `invalid_request_error`. When the data retention configuration doesn't satisfy a Covered Model (a model requiring 30-day retention unless the organization qualifies for zero data retention), the message is "In order to access this model, your organization or workspace must have data retention enabled." A HIPAA-enabled organization can instead receive "The requested features are not available for HIPAA-configured organizations: code_execution." That message names the refused features, which are ineligible under HIPAA readiness. Remove them and retry, or move a workload that needs them and doesn't require HIPAA readiness to a separate organization.

**The 404 branch guesses.** Claude Mythos 5.2, 5.1 and 5 report an unmet retention requirement as a 404 `not_found_error` rather than a 400. The same 404 can mean the organization lacks access to the model, so the account team should confirm access before anyone turns on retention.

**The last line is wrong.** A successful request isn't proof of coverage under the Business Associate Agreement (BAA), and the HIPAA error can't be relied on to catch uncovered features. Check the BAA before sending protected health information.

```python
def advise(status, body, is_mythos):
    error = body.get("error", {})
    message = error.get("message", "")
    if status == 400 and "HIPAA-configured organizations" in message:
        return "remove the named features and retry"
    if status == 400 and "data retention enabled" in message:
        return "review the workspace's retention configuration"
    if status == 404 and is_mythos:
        return "confirm model access with the account team first"
    return "no conclusion about retention or BAA coverage"
```